**One hotel group, four projects**

The engineering lead of a hotel group has four ideas queued and has been assigning the same Claude model to all of them out of habit. Anthropic's model selection matrix pairs each kind of need with a model to consider first, and the four projects land in different rows:

* A market study that needs the highest capability available points to Claude Fable 5.2.
* An autonomous rework of the reservations backend is complex agentic coding and enterprise work, which points to Claude Opus 5.6.
* A well-scoped agent that analyzes occupancy data needs speed together with capability, which points to Claude Sonnet 5.6.
* A lobby chat widget needs the lowest latency and price, which points to Claude Haiku 5.5.

Each pairing says where testing should begin. The lead still compares results on the group's real prompts and data.